If scheduled work inside a Claude Code project stops running in a Team or Enterprise organization, one possible cause is that the organization turned Projects, a public beta feature, off. A project's cloud scheduled tasks, which normally run as threads in the project, skip their runs during that time. The toggle to check is **Project coordinator**, at **Organization settings > Projects**.